Effort is a Claude Platform parameter that determines how many tokens Claude spends on its response to a request. Raising the level makes Claude use more tokens in exchange for more capability. Lowering it gives up some capability and yields responses that arrive faster and cost less. Because the setting is a parameter, a developer can move between thorough and token-efficient responses while keeping the same model. The levels, from lowest to highest, are `low`, `medium`, `high`, `xhigh` and `max`, and the top two are not available on every model.